**Briefing: where OAuth appears in the Zoom plugin for Claude**

Anthropic's `knowledge-work-plugins` repository on GitHub includes a partner-built Zoom plugin that is installed as a local Claude plugin. According to its README, it helps choose the right Zoom surface, shape implementations, debug failures, and route into the right Zoom references "without making the user read the whole doc tree first." This briefing covers three places where OAuth shows up in it.

*Access tokens.* The plugin bundles Zoom MCP connectors, defined in `.mcp.json`. Before using those MCP servers, the user exports bearer tokens for the Zoom surfaces Claude should use. Two of the three placeholders ask for a Zoom user OAuth access token:

```bash
export ZOOM_MCP_ACCESS_TOKEN="your_zoom_user_oauth_access_token"
export ZOOM_DOCS_MCP_ACCESS_TOKEN="your_zoom_docs_mcp_access_token"
export ZOOM_WHITEBOARD_MCP_ACCESS_TOKEN="your_zoom_user_oauth_access_token"
```

*App setup.* Among the slash workflows, which are skills under `skills/`, `/setup-zoom-oauth` handles the choice of auth model, scopes, and redirect flow for a Zoom app.

*Troubleshooting.* An OAuth skill in the plugin carries a short page called "Scope Issues" in its `troubleshooting` folder. Its only numeric content is the line "Common OAuth error codes: 4700-4741". Codes are not described one by one there. Instead, the page names the skill's `references/oauth-errors.md` file, written as the relative path `../references/oauth-errors.md`, as the complete error reference and sends readers to it for details on a specific error. Someone who meets a Zoom OAuth code in the 4700-4741 range therefore learns from "Scope Issues" that it is a common one, and consults `oauth-errors.md` for the specifics.